**Tracing the no-value row back to people**

A beta Usage and Cost Analytics API report grouped by `tags.claude_apps[cost_code]` includes a row for usage with no value, but that row doesn't say whose usage it is. An eligible Claude Enterprise organization gets that answer with two changes to the same request. The tag grouping is replaced by `actor`, and a `claude_apps` filter with an empty value is added. In a URL the filter reads:

```
tags[claude_apps][cost_code][]=
```